**Worked example: one feature through the Harness Loop agents**

Suppose a project needs a new settings screen, along with backend code that supplies the screen's data. Harness Loop by Thinh Le, a Claude marketplace plugin, provides five role agents for work like this, each owning one stage: designer (1), architect (2), builder (3), reviewer (4) and verifier (5).

The designer goes first, because it is used before any interface component is built. It covers the visual system and tokens, and treats the settings page as a named screen with its states. It also renders and checks its own designs.

Next the architect takes stage 2 and settles the technical design, including the contract between the screen and the backend.

With the design settled, building starts. A builder implements one slice within one area of the codebase, so this example uses two of them: one for the interface area and one for the backend area. They run in parallel against the same contracts.

After implementation, the reviewer examines the change set. It checks correctness, contract fidelity, duplication, convention drift and guardrail breaches.

The verifier closes the loop, and it is read-only. The place where backend data reaches the screen is a seam, with the backend as producer and the screen as consumer. The verifier cross-reads both sides in the same pass, does this for every seam, and runs the project's recorded checks. It is used after review, and also per slice as slices land.